Ingrid keeps a second checkout of her game engine beside the main one, as a sibling git worktree for a rendering experiment. She started Claude Code in the main folder and asked for shader changes in the sibling, and her shader conventions were never applied.

Those conventions are a Claude Code skill (a `SKILL.md` file of instructions) that sets the `paths` field. To have such a skill activate for files in a sibling git worktree, she has these options:

- Start Claude Code in that worktree.
- Move the current session there with `/cd`.
- Add the worktree with `/add-dir`, and also ask Claude to `cd` there.

The last route has two steps, and the `cd` request is part of it. Since Ingrid wants to keep her session, she moves it to the worktree with `/cd`.